**Q: I'm new to these tools. What does everyday Claude Code use look like for Wiz's engineers?**

According to Anthropic's Wiz customer story, the team started by using Claude Code to understand unfamiliar code faster. Engineers now also use it to review code and to plan architecture and features. Individual developers run multiple Claude Code instances at once, each on a separate feature, and some have moved away from traditional IDEs entirely.

The team built custom MCP connectors that link Claude Code to its monitoring systems, so it can help detect and debug issues in production and test environments. At the time of the story, the team was also building a Claude-powered agent that monitors production code, detects bugs and anomalies, and surfaces issues before they escalate.